**Q: If I approve a drafted playbook at the oncall-kit's Mine gate, its low-confidence markers still stay on, right?**

Right. Under the `oncall-setup` skill in Anthropic's oncall-kit, low-confidence rows remain marked even after the Phase 1 (Mine) gate, and only repeated confirmation in production removes the annotation.

Your review at that gate covers the failure classes, the symptom-named clusters that Claude grouped past incidents into. Following the gate post's header of self-checks, Claude posts a summary table (class → incident count → confidence) and the draft files, all reviewable markdown. It then asks you to correct, delete or confirm each class. Confirming a class doesn't clear the markers on its weaker rows.